**Dependencies carried in the import line of a Deno skill script**

With Deno, a TypeScript file in an Agent Skill's `scripts/` directory names each package and version in its imports and runs with `deno run scripts/extract.ts`. An exact semver version looks like `@1.0.0`, and a compatible range like `@^1.0.0`. Downloads land in a global cache, which `--reload` refreshes. Prefer packages with pre-built binaries, because native addons built with node-gyp might fail. The prefixes that enable all this are the import specifiers `npm:`, for npm packages, and `jsr:`, for Deno-native ones.

```typescript
#!/usr/bin/env -S deno run

import * as cheerio from "npm:cheerio@1.0.0";
```